**What's the markup for Sign in with Claude: `<button>`, `<img>`, script?**

*Want the HTML structure.*

Anthropic's sample for the Claude Platform OAuth (beta) sign-in button is an anchor. The `<a>` has the `claude-button` class and contains an inline SVG logo, followed by the words. Here it is with the long path data shortened to `...`:

```html
<a class="claude-button" href="/auth/claude">
  <svg xmlns="http://www.w3.org/2000/svg" viewBox="0 0 24 24" width="20" height="20" aria-hidden="true">
    <path fill="#D97757" d="..."/>
  </svg>
  Sign in with Claude
</a>
```

Copy the full `d` value from Anthropic's sample so that the logo draws. The `href` leads to your back-end route that starts the sign-in, and the markup needs Anthropic's button CSS as well.